**Where standalone files land after moving into a Claude Code plugin**

Converting a standalone Claude Code setup into a plugin changes where each file lives. MCP configuration ends up in `.mcp.json`, hooks are written to `hooks/hooks.json`, agents move into `agents/`, and skills move into `skills/`. All four locations sit beneath the same parent, which is the directory of the plugin itself. That parent directory is known as the plugin root.